Yesterday a developer at a recipe-app company signed in from his laptop to read some messages that Anthropic had flagged. Today his usual test script for the meal-planning feature fails, although he has changed no code.

The earlier sign-in is still in effect. On Claude Platform, CLI sign-in for the Safety Cases API (beta, part of the Compliance API) makes `flagged-messages` the active profile for every client on the computer. Its token, scoped to `flagged_messages:read`, only reads flagged messages, so other requests that use it fail.

Once the reading is done, he logs out of that profile:

```bash
ant auth logout --profile flagged-messages
```

Then he switches back to the CLI profile that he used before. A developer who has no other profile runs a different command instead:

```bash
ant auth logout --all
```